Thirty-eight percent of repairs at a distillery on Scotland's west coast were reactive, because fragmented data left technicians responding to problems rather than heading them off, and the downtime was costly. The facility, which had just finished a major expansion, belongs to William Grant & Sons, the company whose distilleries make Grant's whisky and Hendrick's gin. It then took up Resolve, the Claude-based assistant from IFS Nexus Black.